Your Anthropic account team is the contact for three blockers during Enterprise Frontier Safeguards (EFS, beta) setup on Claude Platform on AWS. Reach out if the Claude Console hides the **Enterprise Frontier Safeguards** card. Reach out before saving if **Safety Case and Transcript storage** doesn't appear. And if your bucket is refused, get in touch before connecting a different one. A visible card with an **Ineligible** badge is another matter: the badge's tooltip tells you why and what to do.